# Decision guide: which peers and metrics `/comps` uses

Two choices shape a comparable company analysis built with the `/comps` command from Anthropic's anthropics/financial-services repository (financial-analysis plugin): which companies go in, and which metrics describe them.

**Does a company belong in the peer group?** The command asks for 4-6 truly comparable companies and gives Claude four criteria. A peer has a similar business model, a similar scale or market cap range, the same industry or sector, and comparable geography.

**Where should the data come from?** MCP (Model Context Protocol) sources take priority if they are available.

**Which metrics form the base set?** The operating metrics are Revenue, Growth, Gross Margin, EBITDA (earnings before interest, taxes, depreciation and amortization) and EBITDA Margin. The valuation metrics are Market Cap, Enterprise Value (EV), EV/Revenue, EV/EBITDA and P/E (price to earnings).

**What is added for the industry?** The command lists extra metrics for five industries:

| If the companies are in | Add |
|---|---|
| Software/SaaS | ARR, Net Dollar Retention, Rule of 40 |
| Retail | Same-store sales, Inventory Turns |
| Financials | ROE, ROA, Efficiency Ratio |
| Manufacturing | Asset Turnover, CapEx/Revenue |
| Healthcare | R&D/Revenue, Pipeline Value |

ARR stands for annual recurring revenue, ROE for return on equity and ROA for return on assets. CapEx is capital expenditure, and R&D is research and development.

These metrics supplement the base set. A manufacturing analysis, for instance, still reports EBITDA Margin and EV/EBITDA, and it gains Asset Turnover and CapEx/Revenue. A healthcare analysis keeps the same base set and gains R&D/Revenue and Pipeline Value.